**Q: We're designing our first multi-agent system and can't agree on a structure. What does Anthropic suggest as the default?**

Sequential. Anthropic's March 2026 article on common workflow patterns for AI agents advises starting with the simplest pattern that solves the problem and defaulting to a sequential workflow, where tasks run in a fixed order. It sets conditions for the other two patterns. Move to a parallel workflow, where agents run at the same time, when latency is the bottleneck and the tasks are independent. Add evaluator-optimizer loops, which refine an output iteratively through structured feedback, only when the quality improvement can be measured.